Whether an extended thinking request fits the model's context window depends on a sum, not on the prompt alone. On the Claude API, one term is the number of input tokens, which token counting supplies. The other is the `max_tokens` value set on the request. For Claude Sonnet 5.5, the Claude Cookbook adds its counted input to a `max_tokens` of 16000 and prints the result in Python, where `base_token_count` is the `input_tokens` value from `client.messages.count_tokens`:

```python
max_tokens = 16000
print(
    f"Input tokens + max_tokens = {base_token_count + max_tokens} (this total must fit in the model's context window)"
)
```